University administrators are the recommended contact for people who use Claude for Education, Anthropic's commercial product offered through university partnerships. Anthropic encourages anyone with questions about their Claude for Education plan account to get in touch with their university's administrator, or administrators where there is more than one.